**Scope and reversal of Disable operator-only tokenless authentication**

**Disable operator-only tokenless authentication** has a narrow reach in Linked billing, part of the Claude Platform OAuth beta. It stops the operator service account from billing a linked customer without that customer's access token. Two jobs remain open to the service account: managing user profiles and sending the requests that you, the operator, pay for. The choice isn't permanent either. Turning the same setting off in the Claude Console returns the app to the default, operator-only authentication.